To get a supplier's confirmation of a purchase order, the agent in the StockPilot workshop is given a fixed message to fill in. Its slots cover the supplier's name, order ID, quantity, SKU, product name, price per unit, requested delivery date and an expedite note, and it closes with the signature "StockPilot":

```
Subject: PO {{po_id}} — {{qty}} × {{sku}}

Hi {{supplier_name}},

Please confirm PO {{po_id}} for {{qty}} units of {{sku}} ({{product_name}}) at ${{unit_price}}/unit.
Requested delivery: {{requested_date}}. {{expedite_note}}

Thanks,
StockPilot
```

This is the supplier email template defined in the notify-templates skill of anthropics/cwc-workshops.